**Exercise: fix this project's policies for an EFS bucket**

*Problem.* A Google Cloud project will hold a bucket in `us-east5` for customer-owned storage, a feature of Enterprise Frontier Safeguards (EFS, in beta). The bucket is created by applying a Terraform setup file from the Claude Console. Domain-restricted sharing, which limits IAM grants to the organization's members, is on through `constraints/iam.allowedPolicyMemberDomains`. The organization also sets policies on key protection levels, key projects and resource locations. What has to be true before the apply?

*Solution.*

**Sharing.** The domains constraint lists whole organizations only, unlike `constraints/iam.managed.allowedPolicyMembers`, which lists single accounts. There are two valid answers:

- Enforce `constraints/iam.managed.allowedPolicyMembers` on this project with your own organization and the required accounts, then override `constraints/iam.allowedPolicyMemberDomains`.
- Force account access: take the domains constraint off this project, apply, and put it back. Any later apply that adds or replaces a grant needs the same sequence.

**Accounts.** Anthropic's seven all end in `@anthropic-storage-us.iam.gserviceaccount.com`: `anthropic-efs-review`, `anthropic-efs-media-erasure`, `anthropic-efs-ingest`, `anthropic-efs-transcripts`, `anthropic-efs-maintenance`, `anthropic-efs-verify` and `anthropic-efs-read`. The project's own Cloud Storage service agent is required too. A policy entry puts `serviceAccount:` in front of each address.

**Key and location.**

| Constraint | Must allow |
| --- | --- |
| `constraints/gcp.resourceLocations` | `us-east5`, the bucket's region |
| `constraints/gcp.restrictCmekCryptoKeyProjects` | This project |
| `constraints/cloudkms.allowedProtectionLevels` | `HSM` |

**Timing.** Give a policy change up to 15 minutes to take effect before applying.

*Variation.* If both sharing constraints already apply to the project, change both, adding all the required accounts to the one that lists single accounts.